Two kinds of comparison came back when Claude Haiku 5.5 extracted Apple's net sales from quarterly statements. One matched a quarter with its prior-year counterpart, such as Q2 FY2023 at $94,836 million versus Q2 FY2022 at $97,278 million. The other, kept in its own tables, gave year-to-date totals: six months for Q2 FY2023 and nine months for Q3 FY2023. Both were Markdown tables showing the change in dollars and in percent, as displayed in the Claude Cookbook recipe "Using Haiku as a sub-agent".